**Two of us automate Claude workspace limits with separate scripts. Mine errored halfway through an update with several entries. What state is the workspace in, and could rerunning it hurt my colleague's changes?**

It may be partly updated. After a Set Workspace Rate Limits request (Rate Limits API) passes validation, its entries are applied one at a time. When one fails, you get an error and the earlier entries remain in place.

Rerunning the same request is safe in itself, since every entry sets or clears an absolute value rather than adjusting by an increment. Your colleague is the risk: the resend replaces whatever they changed in the meantime on the limiter types your request names. Types that your request leaves out keep their current values.